Giving a subagent an MCP server in the TypeScript Agent SDK can be done in two ways. If the server is configured at local, project or user scope, its name as a string is enough. Otherwise, supply a record with a single server name mapped to a config of type `McpServerConfigForProcessTransport`, which is any of `McpStdioServerConfig`, `McpSSEServerConfig`, `McpHttpServerConfig` or `McpSdkServerConfig`. Either form describes one server, and the type covering both is `AgentMcpServerSpec`, used in the `mcpServers` array of an `AgentDefinition`.

```typescript
// "tickets" is a server configured at project scope
const spec: AgentMcpServerSpec = "tickets";
```